The ad-manager skill's diagnostics reference, in Anthropic's Small Business plugin, defines campaign statuses against the account's own trailing 90-day average. Working means cost per result is within 15% of that average or better, with volume steady or rising. Watch means cost per result is 15-40% worse, or frequency (times the average person saw the ad) is above 3, or volume has fallen two weeks running. Problem means cost per result is more than 40% worse, or the campaign is spending with zero results for 14+ days.